**List Session Threads on Claude Platform on AWS**

List Session Threads, the beta Managed Agents endpoint that returns a session's threads, is reached on Claude Platform on AWS at a regional `aws-external-anthropic` host. The curl example signs the request with `--aws-sigv4` and the AWS key pair in `--user`, and it adds a session token header and a workspace ID header to the version and beta headers.

```bash
curl https://aws-external-anthropic.$AWS_REGION.api.aws/v1/sessions/$SESSION_ID/threads \
    -H 'anthropic-version: 2026-10-21' \
    -H 'anthropic-beta: managed-agents-2026-04-01' \
    --aws-sigv4 "aws:amz:$AWS_REGION:aws-external-anthropic" \
    --user "$AWS_ACCESS_KEY_ID:$AWS_SECRET_ACCESS_KEY" \
    -H "x-amz-security-token: $AWS_SESSION_TOKEN" \
    -H "anthropic-workspace-id: $ANTHROPIC_AWS_WORKSPACE_ID"
```